# Dependency inventory: what each ecosystem calls the Anthropic SDK

Suppose one company has four small programs that call the Claude API, written in TypeScript, C#, Go and Java, and someone must list the Anthropic SDK dependency for each. The name differs in every ecosystem.

**npm (TypeScript): `@anthropic-ai/sdk`.** Code brings in the client class with `import Anthropic from "@anthropic-ai/sdk"`. The starter folder is `claude-quickstart`, set up as follows, and its script runs through `npx tsx quickstart.ts`.

```bash
npm init -y
npm pkg set type=module
npm install @anthropic-ai/sdk
```

**.NET (C#): `Anthropic`.** The starter is a console project named `ClaudeQuickstart` that launches with `dotnet run`. Search the code for `var client = new AnthropicClient();`, since the client class is `AnthropicClient`.

```bash
dotnet add package Anthropic
```

**Go modules: `github.com/anthropics/anthropic-sdk-go/v2`.** This path shows up twice, once in the `go get` command and again in the `import` block of `main.go`.

```bash
mkdir claude-quickstart && cd claude-quickstart
go mod init claude-quickstart
go get github.com/anthropics/anthropic-sdk-go/v2
```

**Maven (Java): `com.anthropic:anthropic-java`.** The starter `pom.xml` declares it as the only dependency, at version 3.27.0.

```xml
<dependency>
  <groupId>com.anthropic</groupId>
  <artifactId>anthropic-java</artifactId>
  <version>3.27.0</version>
</dependency>
```

Other values in that `pom.xml` describe the project rather than the SDK, so keep them out of the SDK entry. They are `modelVersion` 4.0.0, the coordinates `com.example:quickstart` at `1.0-SNAPSHOT`, `maven.compiler.release` 25 and the UTF-8 source encoding.